**`update` methods under `client.beta.organization` send POST (Anthropic TypeScript SDK, beta)**

The beta `update` methods for organization users, workspaces, workspace rate limits, workspace members, workspace service accounts, compliance settings, the IP allowlist and Google project data controls share one HTTP verb. In the Anthropic TypeScript SDK each of them sends POST, not PUT or PATCH, to an endpoint under `/v1/organizations/`.

```ts
client.beta.organization.users.update(userID, { ...params })
client.beta.organization.workspaces.update(workspaceID, { ...params })
client.beta.organization.workspaces.rateLimits.update(rateLimitID, { ...params })
client.beta.organization.workspaces.members.update(userID, { ...params })
client.beta.organization.workspaces.serviceAccounts.update(serviceAccountID, { ...params })
client.beta.organization.complianceSettings.update({ ...params })
client.beta.organization.ipAllowlist.update({ ...params })
client.beta.organization.providers.google.projects.dataControls.update(projectNumber, { ...params })
```